Consider a chat application that sends a thinking budget of 2,048 for easy turns and 8,192 for hard ones within a single Claude API conversation. Changing the number makes the conversation's cached messages miss, because the budget belongs to the cached prompt. The developer sees cache hits fall to zero. The setting responsible is `budget_tokens` in extended thinking, the deprecated fixed-budget mode for earlier Claude models. The application should pick one value and hold it for the whole conversation.